**Briefing: the "Ship your first Managed Agent" workshop at Code w/ Claude 2026**

*What it was.* "Ship your first Managed Agent" was a workshop session on the program of Code w/ Claude 2026. Koki Yoshida of Anthropic led it, and the schedule placed it at 11:00 – 11:45, a 45-minute slot.

*What attendees were to build.* The session description set one concrete project: a working incident-investigator agent, built and shipped on Anthropic's Managed Agents platform. It listed three kinds of work for the build:

- defining an Agent, an Environment, and a Session
- streaming events
- wiring up custom tools

All of this, the description said, would be done in six functions.

*What attendees were to take away.* The description promised three outcomes. The first was a running agent. The second was the mental model for the server-side loop. The third was a roadmap to production features of Managed Agents, for which the description named subagents, vaults, and memory as examples.

*How the parts relate.* The description separated the features that went into the build from the features covered as a roadmap. Agent, Environment, and Session definitions, event streaming, and custom tools belonged to the six-function incident investigator. Subagents, vaults, and memory appeared in the description as production features that the roadmap pointed toward.